A build engineer wrote a Python guard that vets shell commands before his agent runs them. One day the guard crashed, and the command went on to the normal permission flow anyway.

On most events, the Claude Agent SDK lets the action go ahead when a hook callback throws or returns invalid output. The hook matcher's `onFailure` option (`on_failure` in Python) sets what a failed callback does. It takes `"continue"` or `"block"` and defaults to `undefined`. Setting `"block"` blocks the action when the callback fails:

```python
options = ClaudeAgentOptions(
    hooks={
        "PreToolUse": [
            HookMatcher(matcher="Bash", hooks=[check_policy], on_failure="block")
        ]
    }
)
```

This requires Python Agent SDK v0.2.177 or later, or TypeScript Agent SDK v0.3.317 or later. A callback path with no `return` counts as failing, so `check_policy`, his guard, should return `{}` when it has no opinion. Some events don't always block: `Stop`, `SubagentStop`, `TaskCompleted` and `TeammateIdle` ignore the option, and `PermissionRequest` also behaves differently.